A community hospital is about to join a multi-site, NIH-funded study, and its research administrator wants to know what the hospital itself must have in place. The NIH/FDA clinical trial protocol template, bundled with Anthropic's clinical-trial-protocol skill in the anthropics/healthcare repository, names two duties in its Statement of Compliance instructions.

First, each engaged institution must have a current Federal-Wide Assurance (FWA), which is issued by the Office for Human Research Protections (OHRP). Second, each must provide the protocol, the associated informed consent documents and the recruitment materials for review and approval by an appropriate Institutional Review Board (IRB) or Ethics Committee (EC). That board or committee has to be registered with OHRP.

Because the wording covers each engaged institution, the administrator checks that her own hospital's FWA is current and that the reviewing IRB or EC is OHRP-registered.